The pulse day record in the claude-for-manufacturing plugin is the stored history of the morning plant pulse. It is kept in the Operations Command Center dashboard's own database as one row per site per production day. The run that computed a day writes its row, and every later run reads the rows to draw the trend. The record was introduced because the pulse used to compare against "the prior report," a page it had no way to read back: a scheduled run starts in a fresh session and remembers nothing.